# Worked example: the sharing counts on a moved artifact folder

A `claude_artifact_folder_moved` activity in the Claude Compliance API feed (`GET /v1/compliance/activities`) summarizes how a move changed the sharing of the folders around the moved one. "Containing folders" means those that hold it directly or through other folders.

A folder named Drafts sits in Planning, which sits in Ops. It is moved to Launch, which is inside no other folder. The artifacts and subfolders in Drafts go along without move records of their own. Sharing is as follows:

- Ana: individually shared on Planning only.
- Ben: individually shared on Launch only.
- Chen: a higher level on Planning, a lower level on both Ops and Launch.
- Dee: a lower level on Planning, a higher level on Launch.
- Eli: reaches Launch only through a group.
- Ops is shared with the whole organization, and Launch is not.

The resulting fields:

```json
{
  "type": "claude_artifact_folder_moved",
  "member_gained_count": 1,
  "member_lost_count": 1,
  "member_lowered_count": 1,
  "member_raised_count": 1,
  "organization_sharing_change": "lost"
}
```

Ben is the gain and Ana the loss. Chen counts as lowered because a person's level is the highest that any containing folder gave. Dee counts as raised. Eli is left out, since access through a group or organization-wide sharing is not counted, so a zero would not prove that nobody gained or lost access. Ana could still reach Drafts through its own sharing, which is not compared.

`organization_sharing_change` is `lost` because a containing folder gave the organization access before and none does after. The other values are `gained`, `raised`, `lowered`, `unchanged` and `unspecified`. It follows the sharing saved on the folders, which can differ from who can open them, for example while organization-wide sharing is turned off. All five summary fields are absent when they could not be determined.